**Worked example: a new "analytics" workspace joins a workspace-limited AWS KMS key**

An organization on Claude Platform uses a customer-managed encryption key (CMEK) held in AWS KMS. It plans to add a workspace named analytics and wants the key usable by only two workspaces: analytics and an existing one named reporting. A key policy identifies each workspace by its compartment ID.

**Step 1: create analytics without the key.** A workspace's compartment ID has to be in the key policy before the key is attached to that workspace, so a new workspace starts out with no key.

**Step 2: read both IDs.** The Get Workspace endpoint returns the value for each workspace in `compartment_id`.

**Step 3: rewrite the statement.** The team replaces the existing `AllowAnthropicCMEKCrypto` statement in its key policy with the one below, filling in the Anthropic organization ID and both compartment IDs.

```json
{
  "Sid": "AllowAnthropicCMEKCrypto",
  "Effect": "Allow",
  "Principal": {
    "AWS": "arn:aws:iam::915198916910:role/anthropic-cmek-client-us"
  },
  "Action": ["kms:Encrypt", "kms:Decrypt"],
  "Resource": "*",
  "Condition": {
    "StringEquals": {
      "kms:EncryptionContext:anthropic:org_uuid": ["<ORGANIZATION_UUID>"]
    },
    "StringEqualsIfExists": {
      "kms:EncryptionContext:anthropic:compartment_uuid": [
        "<REPORTING_COMPARTMENT_UUID>",
        "<ANALYTICS_COMPARTMENT_UUID>"
      ]
    }
  }
}
```

If the key already protects data, for instance from reporting, this statement is not enough. Such a key needs one more statement, which this example doesn't show.

**Step 4: save the policy.** At https://console.aws.amazon.com/kms, the administrator opens the key, clicks the **Key policy** tab, clicks **Switch to policy view** if that option appears, and clicks **Edit**. They replace the JSON with the updated key policy and click **Save changes**.

**Step 5: attach the key to analytics.** Its compartment ID is now listed, so the required order is met.